**Troubleshooting: Claude Cowork Is Producing the Wrong Thing**

The right fix depends on when you notice the problem and how large it is.

**Symptom: While the task is running, Claude is using the wrong source, format or tone.**
Interrupt right away and say what should change. Chat habits push many people to wait until the response finishes and then regenerate, but that instinct works against you in Claude Cowork. Cowork is built for course corrections, and a redirect costs little. To catch these problems early, keep an eye on Claude's plan and progress as it works.

**Symptom: The run is substantially off track.**
Stop the run. Refine the prompt using what the attempt taught you, then start again. This option suits cases where the direction is wrong enough that a quick redirect will not do.

**Symptom: The task finished and the draft is mostly right.**
Tell Claude what to change instead of starting over. Claude remembers the conversation in Cowork, and editing an existing draft is faster than regenerating it. A request such as "shorten the summary and move the table to the top" is enough.

**Symptom: The task finished and the draft is wrong at its foundation.**
A fundamentally wrong draft means the prompt lacked an essential piece of context. Work out what that piece was, point Claude to it, and ask Claude to make adjustments. For example, if a brief ignored the document that set this year's targets, direct Claude to that document and ask it to revise the brief accordingly.